For twenty minutes, a developer at a catering company has searched for an agreement to sign. Anthropic approved the application that the vendor of its menu-planning assistant requested, and she expects a checkbox that switches the new retention handling on.

The data retention exemption has no terms to accept. Under it, Covered Models, the Claude models that require data retention, run under the vendor's Legacy zero data retention (Legacy ZDR). Her task is to tell the vendor that the company is approved. Approval alone changes nothing, because the exemption applies once the vendor moves the company's requests, so she should also ask when that's done. Limits apply: the vendor must have Legacy ZDR and have completed its own steps with Anthropic, the approval covers only internal use, and Cyber Verification Program requests aren't covered.